Funnel analysis, charting and analytical writing are three of the skills (markdown instruction files for Claude) in Anthropic's Claude Tag analytics deployment in Slack, as its data team described it in August 2026. The funnel analysis skill holds canonical stage definitions for key product funnels so that responses stay consistent. Charting covers which chart type suits which question, color palettes, and when a table is clearer than a plot. Analytical writing sets the structure of a finding (TL;DR first, number, mechanism, caveat) and the level of hedging appropriate to the degree of confidence.